Leaving calls untouched does not preserve the old response fields once the Anthropic SDK or CLI is upgraded. A team that manages Claude API telemetry destinations (OTLP endpoints for OpenTelemetry spans) will see `delivery_health.traces.last_error` where it used to read `delivery_health.last_error`, even from the methods it called during the beta. Those methods remain available, but they send no beta header in upgraded versions. The migration path is to upgrade, adopt the new names, and call the methods from outside `beta`, which in Python means `client.organization.telemetry_destinations`.